Archive is the environment operation in Claude Managed Agents (beta) that closes a container template to new work without stopping current work. After `POST /v1/environments/{id}/archive`, a new session cannot name that environment in its `environment_id`, while sessions already using it carry on. The environment becomes read-only. Check the ID before sending the request, because archive is a terminal state and cannot be reversed.